"The new model can't use the old reasoning, so we delete it" reads a comment in the router of a wedding-planning chatbot. The function beneath it filters out every block whose `type` is `"thinking"` whenever the Claude model changes.

That filter should go. Under preserved thinking, removing thinking on a switch is itself an edit to the history, and it can break the chain of blocks, reported for example as `predecessor_missing`. Each block's `signature` records the previous thinking block, so gaps are detectable.

The cleanup is also redundant. The API's model check decides whether the current model can read each block; as of 2026-09-03, a block it could not read was dropped rather than rejected, and the switch returned 200. The router should change `model` and replay thinking blocks byte for byte, never stripping them on a switch.